**Non-deferred tools in a tool search setup**

A non-deferred tool is one whose definition has no `defer_loading` field. In a Claude API request that uses the tool search tool (Claude 4.5 and later models), such a tool is placed in Claude's context immediately, whereas tools marked `defer_loading: true` wait until a search discovers them. The recommended practice is to leave the 3–5 most frequently used tools non-deferred, so that Claude can call them directly with no search beforehand.